Suppose Claude built a code artifact during a claude.ai chat, and a user later produced a second code artifact by sharing content from that same chat. Deleting the chat removes neither one: both artifacts still exist afterward. A Claude Enterprise organization that wants them gone has to take a separate step in the Compliance API, and the endpoint for that step is Delete code artifact.